Under the xlsx skill in Anthropic's anthropics/skills repository, a workbook that Claude itself creates for someone to fill in must include two aids. One is a short legend naming which cells to edit. The other is a single example row of realistic values showing the expected format. The skill limits the example row to newly created files: Claude is never to add one to a file it was asked to edit.